Tomás leads a team of six engineers, and he has noticed that the checks run on AI-written code depend on who is at the keyboard. One person remembers the tests and another forgets the linter. He wants the same checks in every session.

What he is after is a verification loop: a repeating cycle in which an AI agent checks its own work by running tests, linters or custom checks, and fixes what fails before moving on. In Claude Code, verification loops can be packaged as skills, so every session applies the same checks automatically instead of relying on a human to remember them.

To set one up, Tomás writes down the checks his team repeats and turns them into a skill. He can install the skill-creator plugin and let Claude interview him, or hand-write a markdown file in `.claude/skills/` inside the project.